Three lines of code against 50+ lines is the complexity gap that the Zoom plugin's Windows Video SDK guide reports between the two Zoom Video SDK rendering paths. The shorter option is hardware-accelerated, delivers professional quality and suits standard apps; it is the Canvas API, where the SDK renders. The longer option is CPU-bound, its quality depends on the implementation, and it is meant for advanced processing; it is the Raw Data Pipe, where the app renders. This partner-built plugin sits in Anthropic's knowledge-work-plugins repository.